**Worked example: furnishing a room with the Claude for commerce shopping agent**

A customer opens a retailer's app, which runs the shopping agent from the open-source Claude for commerce blueprint, and asks for help furnishing a home office on a fixed budget.

This request is a goal, and planning toward a goal is one of the agent's five on-demand skills. The other four cover search and discovery, purchase research, customer care, and memory and personalization. Grounding, cart and checkout semantics, and presentation rules are not skills. They are needed on most turns, so they sit in the system prompt.

The agent searches the catalog, narrows the desks to a shortlist, compares the finalists, and recommends one. It assembles a coordinated set of items that fits the budget. The comparison and the plan appear as UI components rendered in the conversation, and the same is true of products, order status, and the cart.

Next the customer asks whether a desk can be returned. The answer comes from the retailer's own policy system. Order, delivery, return, and policy questions are all answered from the store's order and policy systems. The customer adds, "Remember that I prefer light wood," and the agent keeps that preference and applies it in later sessions.

Finally the agent fills the cart and hands off to the retailer's checkout. It stages a summary for the customer to confirm in the app. Because this retailer uses a hosted checkout, its back end returns the URL and the host displays it, with the model never handling it.